**The Claude Science molecule sketcher**

The molecule sketcher in Claude Science (beta) lets you draw on a molecule file in Claude, on a computer. Start by asking Claude for a molecule file and opening it. Select **Edit** to draw. When the drawing is finished, select **Done**, then **Save**, and Claude saves your edit.